A developer at an engineering firm loads Claude Enterprise session records into one database table. Her import fails on every laptop session because a required state column is empty, while cloud sessions load fine.

The Compliance API returns different metadata for its two session families.

| | Local sessions (users' machines) | Remote sessions (the cloud) |
| --- | --- | --- |
| Returned by | List and retrieve endpoints | List endpoint |
| Identity | Owner (`user.id` and email address), organization, workspace | Owner, organization |
| Time | `created_at`, `updated_at` | Timestamps |
| Other | `product_surface` | Status, `product_surface`, `scheduled_task_id` |

Local sessions carry no `status`, which explains the failure, so that column must be optional. The `scheduled_task_id` field, which names the Cowork scheduled task whose run started a session, is likewise listed only for remote sessions. Both families provide `product_surface`.